Performance has a specific meaning in the Description and Discernment lesson of Claude Academy's "AI Fluency for Creative Work" course: it is your behavior as a working creator. It is one of three layers of a creative practice, next to Product and Process, and like them it runs its own loop of description and explicit standards. Of the three, Performance is the layer most affected by AI over time.